**Always-allow policy in Go v2: constructor or literal?**

*First week with the Claude Go SDK. What's the right way to create this policy now?*

The struct `BetaManagedAgentsAlwaysAllowPolicyParam` had a single field, a `Type` with one possible value. In Go SDK v2 (API version `2026-10-21`) that field is a constant, so you have nothing to fill in. The SDK gives every struct in this situation a constructor:

```go
anthropic.NewBetaManagedAgentsAlwaysAllowPolicyParam()
```

When the policy is a member of a union, meaning a struct where you set the one `Of...` field for the variant you want, a pointer to the empty struct works as well:

```go
OfAlwaysAllow: &anthropic.BetaManagedAgentsAlwaysAllowPolicyParam{}
```

Both belong to the beta types, as the `Beta` prefix shows.